# Pairing session: setting up a coordinator and its roster

Two developers are configuring a multiagent setup in Claude Managed Agents, in which a coordinator agent works with a roster of member agents.

**Mara:** The coordinator has `"model": "claude-opus-5-6"`. I want it at high effort. Is there an `effort` field next to `system`?

**Dev:** No, effort belongs to the model. Turn the string into an object and put the level in it:

```json
{"id": "claude-opus-5-6", "effort": "high"}
```

**Mara:** Saved. The response shows `"effort": {"type": "high"}`, though I sent a string.

**Dev:** That's expected. Create and update responses return `effort` in object form, and they fill in defaults for the `model` fields you omitted.

**Mara:** Next, the researcher on the roster. Someone defined it with `"inference_geo": "us"` in its `model` object. The coordinator and the summarizer have no such setting.

**Dev:** That setting pins the geography serving its model requests, and a mix like that isn't allowed. Rosters have to be geo-uniform. Either the coordinator and all members carry the same value, or none of them has a pin.

**Mara:** Then all three get `"us"`. The coordinator becomes:

```json
{"id": "claude-opus-5-6", "effort": "high", "inference_geo": "us"}
```

**Dev:** First confirm that `"us"` is in the workspace's `allowed_inference_geos`. The pin is validated against that list when you save each agent.

**Mara:** Is that the only check?

**Dev:** No. It's checked again when a session is created from the agent, and once more on every turn the session serves.